**Q: Some of our brand material is vague. How does the Brand Voice plugin's guideline command show me where the results are uncertain?**

It does so in two ways. The `/brand-voice:generate-guidelines` command, part of Tribe AI's Brand Voice plugin for Claude Cowork, tells Claude to assign a confidence score to each section of the guidelines, so the scoring is per section. For any ambiguity, it also tells Claude to surface open questions, accompanied by agent recommendations. With vague material like yours, the unclear points are meant to reach you as questions with a recommendation attached. Once scores and open questions are in place, the command has Claude present the key findings and offer next steps.